Eleven models form one of the two Bedrock lists for summarizing older turns while resending recent ones verbatim: Claude Haiku 5.5, Sonnet 5, Sonnet 5.5, Opus 4.7, Opus 4.8, Opus 5, Opus 5.5, Mythos 5, Mythos 5.1, Fable 5 and Fable 5.1. Claude Mythos 5 helps tell the lists apart, since it appears here and not under bedrock-runtime. This is the list for keep-tail compaction, in beta, on the Messages API of Amazon Bedrock as distinct from Amazon Bedrock (bedrock-runtime).